`StructuredOutputsRawExample.java` is a sample program in the `anthropic-sdk-java` repository, home of the Claude Java SDK. It demonstrates structured outputs, which make Claude's response follow a JSON schema, using a raw schema. The example is more extensive than a flat object of a few fields: the schema it builds is nested and includes arrays and descriptions. Its path in the repository is `anthropic-java-example/src/main/java/com/anthropic/example/StructuredOutputsRawExample.java`.